# How to build an objections outline with `/subpoena-triage`

The `/subpoena-triage` skill, part of the litigation-legal plugin in Anthropic's claude-for-legal repository, instructs Claude to produce an objections framework: a structured outline of which objections apply and why. It is not the final objections letter. The user finalizes that, often together with outside counsel. The steps below assume a civil third-party document subpoena, where the company is not a party to the lawsuit but someone wants its documents.

1. **Start from the usual categories.** For this type of subpoena the skill names relevance, burden, privilege, and place of compliance or geographic reach.

2. **Test four further grounds.**
   - *Confidentiality:* is a protective order needed?
   - *Duplicative:* does the requester already hold this material from another party?
   - *Not possessed:* does the company lack what is being asked for? If so, that is documented with specificity.
   - *Improperly served:* does service meet the requirements of the forum's rule, which Claude researches in the skill's Step 0?

3. **State the legal basis for each objection.** Every entry carries a pinpoint citation, meaning a reference to the exact provision, drawn from the rule researched in Step 0.

4. **Apply it to this subpoena.** The entry says which document categories and which custodians (the people holding the documents) the objection reaches.

5. **Rate its strength.** The scale has three values: strong, reasonable and weak.

A finished entry therefore has three parts: legal basis, specific application and strength. A duplication objection, for instance, would cite its pinpoint, list the categories that the requester already obtained from another party, and carry one of the three ratings. As with all outputs of the plugin, the outline is a draft for attorney review.